**Microsoft Ads by Markifact: An Overview**

Microsoft Ads by Markifact is a plugin in the Claude marketplace that lets a person create, manage and report on Microsoft Ads from inside Claude. Microsoft Ads also goes by the name Bing Ads, and the plugin's listing uses both names. Markifact is the developer, and the marketplace files the plugin under two categories, Marketing and APIs.

The working part of the plugin is what Markifact calls its Microsoft Ads (Bing Ads) MCP. Markifact's listing credits it with four kinds of work. It builds campaigns of two types, Search and Performance Max. It imports from Google Ads. It manages the settings that control spending and targeting, namely budgets, bids, keywords and negatives. It also runs reports and audits. These capabilities are Markifact's own description of its product.

Markifact attaches one condition to all of this work. In the listing's words, "Every change waits for your approval." A new campaign, an adjusted bid or an added keyword is therefore described as something the user signs off on before it goes through.

The marketplace also shows a developer tier for the plugin, and for Microsoft Ads by Markifact that tier is Verified. Verified plugins come from developers whose identity Anthropic has verified. The label is a statement about who made the plugin: Anthropic has confirmed the developer's identity, while the account of what the plugin does comes from Markifact.